AWS Transform is a plugin listed in the Claude plugin marketplace at claude.com/marketplace/plugins/aws-transform. Its job is to migrate, modernize, and upgrade codebases to AWS. The work is organized as guided, multi-phase workflows, meaning that a migration is carried out in several stages and the user is led through them in turn.